After a reorganization, a sales operations lead has inherited dozens of Tableau reports built by people who have since moved to other teams. She wants to take stock of them, look at individual ones and clear out a few, and she checks whether connecting Tableau to Claude offers anything for that.

The tools that match her task are the workbook tools. Tableau's plugin for Claude, listed in the Claude marketplace, includes three:

```
list-workbooks
get-workbook
delete-workbook
```

Each name lines up with one step of her plan: `list-workbooks` for the inventory, `get-workbook` for a single workbook and `delete-workbook` for removal. Note the plural in the listing tool and the singular in the other two. She adds the plugin with the "Add to Claude" button on its marketplace page.